# Worked Example: Unpacking a Claude Data Export on the Max Plan

Rosa has a personal Claude Max account and has requested a data export, a copy of her account data delivered through an emailed link.

**The download.** Clicking the link gives her one small file, `manifest.json`. She opens it and finds the links to her data. Still signed in to the same account, she opens the first link, waits for that file to finish downloading, and only then opens the next.

**Unzipping.** She ends up with several ZIP files. A Claude export may place some newer chats in a ZIP of their own, and a large export may divide its list of artifacts among multiple ZIPs. Files with identical names may overwrite each other, so Rosa creates one folder per ZIP and extracts each separately.

**Reading the chats.** In a newer chat from the separate ZIP, a long tool result is cut short. This is expected: in those chats, long tool results may be shortened and some details omitted.

**Checking plan-specific items.** Because Max is one of the three plans that qualify (Pro, Max, and Ultra), her Claude Duet chats, working notes, and scheduled tasks are present, while her files are not. Her saved monthly recaps are covered too, with some exceptions.

**A missing artifact.** An artifact she made in a chat in August 2026 isn't on the artifact list. Anything made in a chat before September 16, 2026 is a legacy artifact, and the list skips those along with deleted artifacts. Rosa opens the chat where she made it, since that is where a legacy artifact's text usually is.